**Q: I'm new to M&A work and using Anthropic's corporate-legal plugin. Some contracts on our disclosure schedule need consent for the deal. Where does that get tracked?**

It goes in a separate internal document. The `material-contract-schedule` skill, part of the corporate-legal plugin in the GitHub repository anthropics/claude-for-legal, builds the schedule that lists Material Contracts as the purchase agreement defines them. Step 5 of its workflow tells Claude to build a consent tracking overlay, which records which of those scheduled contracts require consent. The skill directs that this tracking be done "Separately (not in the schedule itself — this is internal)". You end up with two documents: the disclosure schedule, formatted as the purchase agreement requires, and the overlay, which stays internal.